**My understanding is that when Claude asks Ivo something through the plugin, the exchange gets recorded on the Ivo side. Have I got that right?**

That's correct. With the Ivo plugin from the Claude marketplace, every query that Claude sends is saved together with Ivo Assistant's reply. The pair is stored as a chat thread in your Ivo workspace, and the thread is identified by `chatId`. A question comparing the terms of two contracts, for instance, leaves a thread in the workspace that holds both the query and the answer Ivo Assistant gave.